# Postmortem: notes lost when a worker process was killed

**System:** a Claude Managed Agents (beta, Claude API) self-hosted environment. The worker is the process that downloads memory stores into the sandbox and syncs the agent's changes back.

**Summary.** An operator killed the worker in the middle of a session. The agent had just saved three notes to its memory store, and none of them reached the store.

**Why successful tool calls were not enough.** The agent handles memories with the file tools it uses in its working directory. Its `write` and `edit` calls alter only the copy on local disk. That copy goes up at the worker's next sync, or, with an SDK worker (`EnvironmentWorker`), when the session goes idle. Neither had happened yet.

**Why nothing recovered the notes.** A killed worker runs no teardown. Unsynced edits are lost and store directories remain on disk. The leftover directory is a second problem, because a worker fails a work item when anything already exists at a store's path.

**What other endings would have done.**

- A graceful stop of the worker, or a stop of the session's work item, uploads new and changed files and removes the directories. No deletions are sent, so a memory the agent deleted survives in the store unless an earlier sync had deleted it there.
- A session that ends, or stays idle for the worker's idle limit (60 seconds by default), gets a final sync. That sync can take up to 60 seconds, anything not uploaded by then is lost, and the directories are removed afterward.

**Check before blaming a kill.** A leftover directory has another possible cause. Each store directory holds a marker file, `.anthropic-memory-store`, linking it to its store. When the marker is missing or altered and files remain, the worker neither syncs nor removes that directory.